`code_execution_enabled` corresponds to the admin setting "Cloud code execution and file creation" and appears in the response of the Compliance API's `GET /v1/compliance/organizations/{organization_id}/settings`. It reports whether Claude can run code in the cloud and create files in chats. Cowork and Claude Code have settings of their own. `code_execution_network_egress_enabled`, the admin setting "Network access", reports whether code that Claude runs in chats has network access. Its value is false when code execution is off for chats, even if Cowork has network access.